Agents that learn from a law firm's feedback, on matters ranging from writing style to case strategy, were a planned step for one legal AI platform, alongside multi-step drafting and deeper agentic workflows. The stated aim was personalization per case, per lawyer, and per organization. A month before Anthropic's case study recorded this roadmap, the company had widened its scope from managing cases to optimizing firms, taking in attorney workloads, case prioritization, and revenue projections. That company is Eve Legal.